**Where are the delete and rename controls for a Claude chat?**

A user looking for the controls to remove a single chat or to retitle it will find both in one place in the Claude app. After opening the chat, the user clicks a single element to make "Delete" and "Rename" appear together. That element is the conversation's name, located at the top of the screen.